`agent-memory-2026-07-22` is the beta header for memory store requests in Claude Managed Agents. Memory stores are a beta feature that holds an agent's memory across sessions. The header is required on three platforms: the Claude API, Claude Platform on AWS, and Claude Models on Google Cloud (Anthropic managed). It belongs on memory store calls, while session endpoints, including attaching a store to a session, use `managed-agents-2026-04-01`. Amazon Bedrock is the exception and does not use `agent-memory-2026-07-22`.